**Archiving a finished matter in the ip-legal plugin**

When an engagement ends, the ip-legal plugin in Anthropic's claude-for-legal repository relocates its folder from `matters/<slug>/` to `matters/_archived/<slug>/`, where the slug is the matter's short name. Before the move, the plugin verifies the folder is there and records a dated "Closed" entry in the matter's `history.md`. One further step is conditional: only when the finished matter was the active one does `Active matter:` get reset to `none — practice-level context only`. The subcommand responsible is `close`:

```
/ip-legal:matter-workspace close <slug>
```